Once a cost figure stands out, the next steps are to look up that person's cap or to get in touch with them. A cost row grouped by actor in the Usage and Cost Analytics API supports both for a Claude Enterprise member: the ID is in `group.actor.user_id` and the address is in `group.actor.email_address`. In Python, skip rows whose actor is `None` or is not a `"user_actor"` before reading either field.

```python
actor = cost_row.group.actor
if actor is not None and actor.type == "user_actor":
    print(actor.user_id, actor.email_address)
```